Anthropic's Jumpcut case study argues that standard summaries from large language models (LLMs) fall short on screenplays because they miss nuance and subtext. A screenplay of 100+ pages often contains multiple storylines, flashbacks and changing points of view, and the story is woven together through dialogue, scene and action descriptions, and transitions. The case study says these small details are what elevate an award-winning screenplay above the rest.